While building a home-brewing encyclopedia, a developer notices that a cut-off Claude response has a thinking block in `content` but none of the article text. He finds the partial text in another field and plans to copy it into the follow-up request so nothing gets lost.

That copy is unnecessary with Resumable Messages, the beta Claude API feature (header `resumption-2026-10-08`) that continues a paused turn with a resumption token. A paused response sorts its output in two. Finished blocks go in `content`. Unfinished output goes in `incomplete_content`, for example as an `incomplete_text` item.

His next request should include only the complete blocks from `content`, in an assistant message, along with the token. The incomplete ones stay out because the API replays incomplete blocks itself on resume. The article's text block then arrives whole, with the earlier output and the new output together.